# Pull request: simplify the shipping assistant's Claude requests

**Scope:** the Python service that calls the Claude Messages API with our custom `get_order_info` tool.

## Change 1: hold `tool_choice` steady

The service switched `tool_choice`, the parameter that controls tool calls, between `any` and `auto` depending on the turn. We use prompt caching, and each switch invalidates the cached messages, though the tool definitions and system prompt stay cached. Every turn now sends the same value:

```python
tool_choice={"type": "auto"}
```

This also clears the way for Claude Opus 5.5, which returns a 400 error for `any` and `tool`. All models accept `auto`. On turns that need an order lookup, the `user` message now asks for `get_order_info`, and the code checks for a `tool_use` block because the call might not come.

## Change 2: guide the commentary

With `auto`, Claude can explain itself before calling a tool, and customers will see that text. Its style and content respond to the system prompt and to `<examples>` in the prompt, so this PR adds a tone paragraph to the first and three sample sentences to the second. No code depends on the resulting wording.

## Change 3: drop the platform gate

A flag disabled the tool outside the Claude API. It is unnecessary, since the Messages API supports custom tools for every Claude model on the Claude API, Amazon Bedrock, Amazon Bedrock (bedrock-runtime), Claude Platform on AWS, Microsoft Foundry, and both the Anthropic managed and Google managed forms of Claude Models on Google Cloud.

**Reviewer note:** a future Managed Agents version would need a gate. Custom tools there are listed only for the Claude API, Amazon Bedrock, Claude Platform on AWS and Claude Models on Google Cloud (Anthropic managed).